**`Read` and `Edit` deny rules with sandbox auto-allow**

`Read` and `Edit` deny rules are Claude Code permission rules that name file paths. In Claude Code v2.1.345 or later, they can override sandbox auto-allow, which otherwise approves most sandboxed Bash commands without a prompt. Claude Code can ask about or block some sandboxed commands that name a path covered by one of these deny rules. The exception holds even when that path also appears in the `allowRead` list, and it applies to some such commands rather than every one.